Notifying a whole role, for example all admins, about spend limits isn't possible on Claude Platform on AWS. Still, every monthly spend limit that you set must have at least one email recipient. A workspace limit can meet this with a recipient listed under **Workspace limits** in the Claude Console. To cover both the organization limit and workspace limits in one step, add an address under **Organization limit** to **Email recipients**.